After rewording two paragraphs of her plan and adjusting a worksheet by hand, a history teacher asks Claude to shorten the warm-up. Her worry is that her own edits will be wiped out.

For later revisions, the guide claude-artifact.md in Anthropic's k12-lesson-plan-creation skill (repository anthropics/k12-teacher-skills) tells Claude to change `lesson.json`, the lesson's content file, first. In a Claude Doc, Claude edits just the requested part. If part of the Doc reads differently from what Claude wrote, a person changed it, and Claude leaves it alone unless it is the part Claude was asked to change. On the Design canvas that holds the printable pages, Claude reads each affected artboard (one printed page) and keeps the teacher's edits. It changes only what was asked, rewrites just that artboard, and never recreates the canvas.